Admins can intervene in the queue of a Claude Code self-hosted runner pool by re-admitting a session for another runner provisioning attempt, dismissing it, or requeuing it onto a different runner. The Claude Compliance API (`GET /v1/compliance/activities`) files all three actions under `claude_code_runner_pool_session_queue_updated`. Changes to the pool itself are separate: a new pool is `claude_code_runner_pool_created`, changed settings are `claude_code_runner_pool_updated`, and a removed pool is `claude_code_runner_pool_deleted`.